A platform engineer at a logistics firm prefers to serve front-end runtime files from his company's own infrastructure. The firm's Zoom diagnostic page is next on his list, and he needs a way to tell the app where those files live.

Two optional settings cover this for Zoom's Probe SDK, according to the probe-sdk skill reference in the partner-built Zoom plugin for Claude, in the GitHub repository anthropics/knowledge-work-plugins. `PROBE_JS_URL` overrides the URL for the probe runtime JS (JavaScript), and `PROBE_WASM_URL` overrides the URL for the probe runtime WASM (WebAssembly) loader. Each value points to a file hosted by the developer's app or infrastructure. Left empty, as below, they use the defaults:

```bash
PROBE_JS_URL=
PROBE_WASM_URL=
```

He fills in his hosted URLs and keeps them aligned with the package version, which the reference advises to avoid a JS/WASM mismatch.